Looking through old contracts, an IT manager at an office-supplies wholesaler finds two existing arrangements with Anthropic: a Business Associate Agreement (BAA) and Legacy Zero Data Retention (ZDR). She wants the extra safeguards for a new internal quoting assistant on Claude Models on Google Cloud (Anthropic managed), and her shortcut is to email the account team a one-line statement that the current organization handles no health data.

That email should not be sent. Enterprise Frontier Safeguards (EFS, in beta) needs a record that an organization doesn't process protected health information (PHI), but a company holding both a BAA and Legacy ZDR is a special case. It should use EFS in a new organization. It should not confirm that its current organization is free of PHI by either route: not in the Verification Portal, and not through the Anthropic account team.